**I thought running your own sandbox for Claude Managed Agents only worked on the direct Claude API. We use Claude Platform on AWS. Are we out of luck?**

You can use it there. Self-hosted sandboxes are offered on three platforms, in beta on each: the Claude API, Claude Platform on AWS, and Claude Models on Google Cloud (Anthropic managed). The beta header is `managed-agents-2026-04-01`.

Google Cloud carries an extra condition: you write your own worker, and it calls the Environments Work endpoints. When you go through a cloud platform, the worker authenticates with that platform's credentials instead of the environment service key, and tool calls should run where they can't reach those credentials or the cloud metadata server.